Last week Olu detached a Bundle from a Slack channel while reorganizing, then attached it to the same channel again. His inventory script keys its records by the attachment's identifier, and he worries the script will now see a brand-new entry.

It will see the same key. In the Anthropic Terraform provider's `anthropic_beta_claude_tag_bundle_targets` data source (public beta), each item's `id` is the identifier of the Bundle Target, the record of a Bundle's attachment to a Slack channel or workspace. It starts with `btgt_`. The same Bundle and target always give the same `id`, also after a detach and a new attach. No two Bundle Targets have the same `id`, so it works as a unique key.

The identifier is opaque. Olu compares it as a whole value and does not try to read meaning out of its contents.